`locationMetadataEnabled` was a new setting in Claude Desktop v20.10192.0 (2026-12-29) for third-party (3P) deployments. With the value `false`, Claude wasn't told a user's time zone. Otherwise, each user could turn this off individually in Settings > Privacy. One exception applied: in sessions on the user's computer, Claude could still read the computer's clock.